At a budget meeting, a city clerk watches council members squint at a bar chart of eight departments, trying to guess each figure from the gridlines. She wants the numbers readable at a glance.

The graphing skill in the claude-tag-data-viz plugin (GitHub repository anthropics/claude-tag-plugins) has a default for this: label bars with their values when there are roughly a dozen or fewer. Its reason is that "Axes and gridlines are for reading trends, not exact values." Eight departments fall within that range, so under the skill Claude would write each department's figure on its bar. The threshold is approximate, and like the skill's other chart rules it is a default to be departed from when the data argues for it.